Windows Subsystem for Linux (WSL) is an environment in which Windows users can install the `ant` CLI for the Claude API. Inside WSL, the curl install command applies:

```bash
curl -fsSL https://platform.claude.com/install/ant.sh | sh
```

Signing in with the CLI inside WSL affects where code should run. That code belongs inside WSL too, so that it finds the sign-in.